**I maintain a spend dashboard built on the Anthropic Java SDK. A colleague says the usage and cost reports I call are "legacy" now. When did that happen, and can the reports be broken out by parent organization?**

Your colleague is describing version 3.2.0, released on 2026-10-23. In that release the Anthropic Java SDK added usage and cost reports by dimension and marked the older reports as legacy. The other feature in 3.2.0 was support for message threads.

Parent organizations came a little later. Version 3.7.0 (2026-11-09) added both filtering and grouping by parent organization to the usage and cost reports. For your dashboard, 3.2.0 is the minimum for the reports by dimension, and 3.7.0 is the minimum if you want to filter or group by parent organization.